**How do I show only the folder name, not the whole path, in my Claude Code status line?**

Read `workspace.current_dir` from the JSON that Claude Code passes to your script on stdin, then keep the last path segment. Each language in Claude Code's examples has a short way to do it.

Bash:

```bash
input=$(cat)
DIR=$(echo "$input" | jq -r '.workspace.current_dir')
echo "${DIR##*/}"
```

Python, after `import os` and with the JSON parsed into `data`:

```python
directory = os.path.basename(data['workspace']['current_dir'])
```

Node.js, also with the JSON parsed into `data`:

```javascript
const path = require('path');
const dir = path.basename(data.workspace.current_dir);
```

All three drop the parent directories and leave the name of the current folder.